Whether the environment restricts `web_fetch` and `web_search` in Claude Managed Agents depends on how it is configured. A deny-by-default `limited` policy holds the tools to `allowed_hosts`. Two kinds of environment impose no such restriction on them: one whose network policy is `unrestricted`, and one that is self-hosted, meaning its sandbox runs on infrastructure that the developer controls.